To see which Academy enrollments an organization has, a Go application reads GET /v1/organizations/academy/enrollments and receives a page of `anthropic.BetaAcademyEnrollment` values. Listing is the single operation that the Anthropic Go SDK provides for enrollments, so there is no call to fetch one by ID, create one or delete one. The beta method that wraps the endpoint is `List` on `client.Beta.Organization.Academy.Enrollments`:

```go
client.Beta.Organization.Academy.Enrollments.List(ctx context.Context, params anthropic.BetaOrganizationAcademyEnrollmentListParams) (*pagination.PageCursor[anthropic.BetaAcademyEnrollment], error)
```